**Where on disk does a Claude Managed Agents session find its memory stores, and who puts them there?**

The location is `/mnt/memory/` in both environment types of Claude Managed Agents (beta). What differs is how the stores arrive.

In a cloud environment, where Anthropic runs the sandbox, Anthropic mounts the memory stores at `/mnt/memory/`. In a self-hosted sandbox, they are downloaded to `/mnt/memory/` and kept in sync by the worker, which is the program you run on your infrastructure to carry out the agent's bash and file tool calls.

One platform limit applies: on Claude Platform on AWS and Claude Models on Google Cloud (Anthropic managed), only sessions in a cloud environment can use memory stores.